**Q: The Lucid connector for Claude only makes new diagrams, right? It can't do anything with the Lucid documents I already have?**

That is mistaken. Creating diagrams is only part of what the Lucid connector does. Its Claude marketplace listing describes the integration as a "digital bridge" to your existing Lucid documents and names four actions you can take on them from within Claude: search, retrieve, share and summarize. You could, for example, ask Claude to find a Lucid document you made earlier, bring it into the conversation, give you a summary of it and then share it, all from inside Claude.